**Quick question from someone building a support bot on Claude Managed Agents. The customer has already typed their question by the time I open a session. Can I include that message in the same call that creates the session?**

Yes. The beta Create Session endpoint, POST `/v1/sessions`, accepts an `initial_events` array in the request body, and you can place a first user message there. The event has the type `user.message`, and its `content` is an array that holds a text block:

```json
"initial_events": [
  {
    "type": "user.message",
    "content": [
      {"type": "text", "text": "Where is my order #1234?"}
    ]
  }
]
```

Add it beside `agent` and `environment_id`. The same shape appears in Anthropic's examples for `https://api.anthropic.com`, Claude Platform on AWS and Google Cloud (Anthropic managed).